**I entered a vendor password into our Bundle by hand in claude.ai. Is it safe from whatever scripts engineering runs?**

Only if it's read-only. A Claude Tag Bundle credential isn't shielded from the Claude Tag API (beta, Claude Enterprise organizations only) just because a person added it. Any key with the `write:claude_tag` scope can update or delete it unless its `read_only` field is `true`.

So a script holding such a key could change the credential's name, hosts or paths, replace its secret, or remove it, and a deletion can't be undone. The control you have is over the keys: limit who holds one with `write:claude_tag`. A script that only audits credentials needs just `read:claude_tag`.